**`ClaudeAgentOptions` for a GitHub MCP agent**

`ClaudeAgentOptions`, passed to `ClaudeSDKClient` in the Python Claude Agent SDK, holds the settings that attach a Model Context Protocol (MCP) server to an agent. The Claude Cookbook notebook "The observability agent" (September 12, 2025) sets six fields. Here `github_mcp` is a dict, keyed `github`, that starts the GitHub MCP server in Docker. `Agent` is the subagent tool, named `Task` before claude-agent-sdk 0.2.

```python
async with ClaudeSDKClient(
    options=ClaudeAgentOptions(
        model="claude-opus-5-5",
        mcp_servers=github_mcp,
        allowed_tools=["mcp__github"],
        disallowed_tools=["Bash", "Agent", "WebSearch", "WebFetch"],
        permission_mode="acceptEdits",
        setting_sources=[],
    )
) as agent:
    await agent.query(
        "Search for the anthropics/claude-agent-sdk-python repository and give me a few key facts about it."
    )
```